# Questions a new Owner asks about exposed MCP tunnel tokens (Claude Enterprise)

**Why does a copied connect token need an immediate response?**
A connect token is the credential that a cluster or host uses to stay connected to an MCP tunnel. Anyone holding a copy could take requests that were meant for the organization's MCP servers. An Owner cuts off that access by starting right away on the tunnel's page.

**Who counts as an Owner, and where is the page?**
Both the Owner and Primary Owner roles qualify. The tunnel's page opens from **Organization settings > Tunnels** in claude.ai, at https://claude.ai/admin-settings/tunnels. Any step that isn't assigned to the Owner belongs to the engineer who runs the tunnel stack.

**Is proof of theft required?**
No. Two situations start the response: a connect token or a setup token turns up somewhere other people can read it, or there is a suspicion that someone copied one.

**Does every tunnel follow the same steps?**
Two checks come first, in this order. A tunnel whose page has a **Beta** badge or a **Beta token**, or lacks a **Connect tokens** section, begins with the response for a research preview tunnel. Next, if both kinds of token could be exposed, or anything else such as stored keys, a host or an Owner's account, the team checks the criteria for responding to a compromise.

**What do the standard steps include?**
They handle a single kind of exposed token. The Owner revokes it, the engineer and Owner check the tunnel's certificates and tokens, and new connect tokens are deployed. That last step applies only when the leaked credential is a connect token.